Organizations using zero data retention could not, as of Aug 6, 2026, use Anthropic's new option for running Claude Code sessions inside their own network. Eligibility covered Team and Enterprise plans, where the option was a public beta and was switched off by default. Anthropic set out these conditions in its announcement of self-hosted environments for Claude Code.